# Questions about `createSdkMcpServer()` in the TypeScript Agent SDK

**Where does the server run?**
In the same process as your application. `createSdkMcpServer()` returns a `McpSdkServerConfigWithInstance` for that MCP (Model Context Protocol) server.

**What must I pass?**
A `name` is enough. You can add `version`, `instructions`, `alwaysLoad`, `timeout` and `tools`, the last being an array of definitions produced by `tool()`.

```typescript
import { createSdkMcpServer } from "@anthropic-ai/claude-agent-sdk";

const server = createSdkMcpServer({
  name: "catalog",
  version: "1.0.0",
  instructions: "Search the catalog before answering product questions.",
  tools: [lookupTool], // a tool() definition
  timeout: 20000,
});
```

**How do I give the model guidance about the whole server?**
Use `instructions`. The string is part of what `initialize` returns, and it is surfaced to the model as an MCP instructions block.

**Can this server have its own time limit?**
Yes, from TypeScript Agent SDK v0.3.248. `timeout` is in milliseconds, covers this server's tool calls, and is used for this server instead of `MCP_TOOL_TIMEOUT`. Fractions and values below 1000 are ignored by Claude Code.

**How do I stop tools from being deferred?**
Tool search can defer tools instead of placing them in the initial prompt. Setting `alwaysLoad: true` on the server keeps its tools in that prompt. For one tool, set `alwaysLoad: true` in `extras`, the optional final argument of `tool()`, which keeps that tool's full schema there. The server option combines with the per-tool one.

**What else does `extras` hold?**
It takes `annotations`, the MCP behavioral hints given to clients, and `searchHint`, a single-line phrase describing the tool's capability that is shown in the deferred-tool list when tool search is active.